# Worked example: deleting a vault on Google Cloud (Anthropic managed)

A developer who reaches Claude through Google Cloud (Anthropic managed) wants to remove the vault `vlt_011CZkZDLs7fYzm1hXNPeRjv` with the beta Delete a Vault endpoint.

**Building the URL.** The endpoint's route, `/v1/vaults/{vault_id}`, forms the tail of a longer path on `claude.googleapis.com`. Ahead of it come the Google Cloud project, the location `global`, the workspace ID and the segment `invoke`. The workspace ID is written into the path, and this request sends no `anthropic-workspace-id` header.

**Choosing the credential.** No Anthropic API key is involved. The `Authorization` header holds a Google access token, which the shell obtains by running `gcloud auth application-default print-access-token` inside `$(...)`.

**Sending the request.** With `VAULT_ID`, `ANTHROPIC_GOOGLE_CLOUD_PROJECT` and `ANTHROPIC_GOOGLE_CLOUD_WORKSPACE_ID` set, the developer runs:

```bash
curl https://claude.googleapis.com/v1/projects/$ANTHROPIC_GOOGLE_CLOUD_PROJECT/locations/global/workspaces/$ANTHROPIC_GOOGLE_CLOUD_WORKSPACE_ID/invoke/v1/vaults/$VAULT_ID \
    -X DELETE \
    -H 'anthropic-version: 2026-10-21' \
    -H 'anthropic-beta: managed-agents-2026-04-01' \
    -H "Authorization: Bearer $(gcloud auth application-default print-access-token)"
```

The two Anthropic headers set the version to `2026-10-21` and the beta value to `managed-agents-2026-04-01`.

**Interpreting the result.** When a Delete a Vault call succeeds, the status is HTTP 200 and the body has this shape:

```json
{
  "id": "vlt_011CZkZDLs7fYzm1hXNPeRjv",
  "type": "vault_deleted",
  "vault_id": "vlt_011CZkZDLs7fYzm1hXNPeRjv"
}
```

The developer sees `"vault_deleted"` in `type` and finds in `vault_id` the same ID that went into the URL. The deprecated `id` field duplicates it and can be ignored.